**Test connection passes but sessions fail: a certificate purpose problem**

A passing **Test connection** does not prove that sessions will start in Claude Desktop on 3P (third-party inference). From version 19.28495.1 on, two defects in a private root or intermediate certificate can make the agent (the Claude Code engine that runs sessions) reject it: the certificate lacks the marking as a certificate authority, or its extended key usage omits server authentication. Sessions affected this way fail with the message `Unable to connect to API (INVALID_PURPOSE)`.